Clearing an inbound queue and drafting customer emails in two languages were the jobs that one business development representative on Anthropic's Japan team described handling with Claude Managed Agents and Claude Tag. That representative, Shahboz Ibragimov, wrote up his setup in an article that Anthropic published on October 16, 2026, under the title "How an Anthropic BDR in Japan runs his day with Claude Managed Agents."